**Q: We've run CI for years and want hands-off jobs, like recurring dependency checks. Which side of Claude Code Action fits, and what does the step look like?**

Agent mode, also called Automation Mode, fits. It is streamlined for automation and intended for automated PR reviews, scheduled tasks, and workflow automation. Claude Code Action enters it when a `prompt` is provided. The documented example passes `anthropic_api_key` and a `prompt` that covers your case:

```yaml
- uses: anthropics/claude-code-action@v1
  with:
    anthropic_api_key: ${{ secrets.ANTHROPIC_API_KEY }}
    prompt: |
      Check for outdated dependencies and create an issue if any are found.
    # Automatically runs in agent mode when prompt is provided
```

It appears in the action's experimental features documentation, which labels experimental features unstable and not supported for production use.